Results from a custom tool travel back to a Claude Managed Agents session as JSON text, typically built with `json.dumps` in Python. MongoDB documents fetched with pymongo can break that step, because a raw ObjectId in `_id` cannot be serialized to JSON. A handler running in the application's process avoids the problem by leaving the field out of the query results with the projection `{"_id": 0}`.

```python
import json

result = {"notes": list(notes.find({"tag": "todo"}, {"_id": 0}))}
text = json.dumps(result)
```